**Finding the conversation behind a pull request**

A reviewer has left questions on a change that Owen opened two weeks ago with Claude Code's help. Owen remembers discussing the trade-offs in a session, but he has dozens of them and can't recall what this one was called. He has been opening them one at a time.

The pull request's link is enough to find it. Claude Code 2.1.122 (April 28, 2026) changed the `/resume` search box so that pasting a PR URL found the session that created that pull request. The lookup covered GitHub, GitHub Enterprise, GitLab and Bitbucket.

Owen copies the URL from his browser, types `/resume` in Claude Code, and pastes the link into the search box. The match is to the session that created the PR, which is the conversation he wants for answering the reviewer.